**Matching like with like after cutting the case list**

A score of 62% on a high-signal subset and a score of 81% on every case cannot be ranked against each other, since they describe different populations of inputs. A valid confirmation for a Claude app's eval compares two full-set runs: one on the baseline and one on the winning variant at the end. Between those two runs, each round of the improvement loop uses only the subset, the top K discriminating cases.